# Design note: writing a Claude Code mod that shares events with other mods

A Claude Code mod is not necessarily the only one handling an event. Its hooks, the handlers it registers with `on`, join a middleware chain for that event. When a hook calls `next(e)`, control moves to another mod's hook, or to Claude Code's built-in behavior if the end of the chain has been reached, and the call resolves to the result. Three design consequences follow.

**A rewrite travels downstream.** Changing an event means passing `next` a modified copy of it. This JavaScript hook strips surrounding whitespace from a submitted prompt:

```javascript
on('prompt.submit', async ($, e, next) => {
  return next({ ...e, text: e.text.trim() })
})
```

When the prompt was typed as plain text, every later handler receives the trimmed text, and so does Claude.

**An answer cuts off everything after it.** A hook that returns a result without calling `next` has handled the event itself. The chain is short-circuited: mods further along don't run, and Claude Code doesn't perform its own behavior. The value returned has to fit the event, because each event defines its own result shape. The type declarations list those shapes.

**One mod registers an event once per matcher.** A matcher is the optional filter given as the second argument to `on`. Two calls to `on` for `session.start` with no matcher stop the module from loading, with the error `on("session.start") is registered twice without a matcher`. All of a mod's session-start work therefore belongs in a single hook.